# Decision guide: three "try later" messages in Claude Tag's Federated agent access

Three console messages on Claude Tag's **Federated agent access** page ask an admin to wait, and each has a different cause. Two of them concern the connection check, the test that runs when a gateway is connected. The third does not.

| Message | Cause | How long to wait |
| :- | :- | :- |
| "The check can't run right now. Try again later, or skip the check and record why." | Anthropic couldn't produce the check's test tokens | A few minutes |
| "Too many checks in a short time." | The organization ran the check too many times in quick succession | The time the message names |
| "Too many attempts in a short time." | A general request limit | The time the message names |

**If the check can't run,** the problem lies with Anthropic rather than the gateway. Click **Run check and connect** again after the pause.

**If you see "Too many checks",** look beyond your own clicks, since the limit adds up the checks of all admins in the organization. Submitting an address that is already registered triggers the check again and counts toward the limit, except when **Skip the check** is selected. When the goal was only to place an existing gateway in a bundle, use **Add to bundle** (or **Add to another bundle**) in the **Gateways** table rather than entering the address.

**If you see "Too many attempts"** in the **Connect an authorization server** dialog, the connection check is not involved, because registering a token endpoint never runs it. Wait out the stated time and submit again.